A code reviewer wants to trace exactly how a session's credential gets into its sandbox, and where it might be left lying around. In the claude-quickstarts NVIDIA OpenShell demo, the token arrives inside the work item's `secret`, bundled with other tokens the worker has no use for. `on-work.sh` keeps the session token, discards the others, and pipes the result to the worker, which reads it from standard input:

```sh
ant beta:worker run --work-secret-file /dev/stdin
```

As a result, the token does not appear in a file, on a command line, in the sandbox definition the gateway stores, or in the worker's environment. It does sit in the worker's memory, and the agent's shell runs as the same user, so the demo's README says to treat it as readable by the agent.